**`reused_existing`**

`reused_existing` is a row status in the variant manifest of Anthropic's claude-for-manufacturing plugin, added in version 4 of the contract. It means that a variant document with the same name and parameter values already existed, from a partial batch or a re-run, and was measured rather than created again. It sits alongside `generated`, `regeneration_failed`, `skipped` and `hand_authored` as a value of the `status` field.

```yaml
status: reused_existing
```